**Doesn't the Zoom plugin's Android video sample turn auto-join on? I remember it that way.**

It sets auto-join to `false`. The Android Contact Center video pattern in the Zoom plugin (anthropics/knowledge-work-plugins) makes three configuration calls on the video service after `init` and before showing the UI with `fetchUI()`:

```kotlin
service.setVideoPreviewOption(VideoPreviewOption.ZmCCVideoPreviewOptionDefault)
service.setAutoJoinWhenVideoCreated(false)
service.setUseBackwardFacingCameraByDefault(false)
```

The first selects the preview option `VideoPreviewOption.ZmCCVideoPreviewOptionDefault`. The second passes `false` to the auto-join setter, and the third passes `false` to the setter for using the backward-facing camera by default. Here `service` is the object returned by `ZoomCCInterface.getZoomCCVideoService()`.